To get its own numbers before rolling out unified Claude (chat and Claude Cowork in one conversation), a Claude Enterprise organization can start with a small group that mirrors the company. That means several functions, with both Cowork users and people who have never used it. Two weeks of watching usage and collecting feedback is the suggested period, followed by wave-by-wave expansion. This trial is called a pilot, and running one is not required.